During testing of an online auction app, Aiko sees the same bidder appear twice, and sees empty tiles for bidders whose cameras are off.

Three guards at the top of `VideoCanvasManager::SubscribeToUser()` prevent both problems in the Zoom plugin's Video SDK example for Windows. The method returns without subscribing when the user pointer is null, when the user already has an entry in `m_userWindows` (the map from each remote user to a window), or when the user's video is not on.

```cpp
if (!user) return;

if (m_userWindows.find(user) != m_userWindows.end()) {
    return;
}

IZoomVideoSDKRawDataPipe* pipe = user->GetVideoPipe();
if (!pipe || !pipe->getVideoStatus().isOn) {
    return;
}
```

The video check obtains an `IZoomVideoSDKRawDataPipe*` from `user->GetVideoPipe()` and tests `getVideoStatus().isOn`; a null pipe also ends the method. All three checks run before any window is created.